Five external key actions in the `aws-external-anthropic` IAM namespace handle customer-managed encryption key (CMEK) registrations on Claude Platform on AWS:

```text
RegisterKey  POST   /v1/organizations/external_keys
ListKeys     GET    /v1/organizations/external_keys
GetKey       GET    /v1/organizations/external_keys/{id}
UpdateKey    POST   /v1/organizations/external_keys/{id}
DisableKey   DELETE /v1/organizations/external_keys/{id}
```

A registration is an entry in the organization's record of registered AWS KMS key ARNs, and that record is all these actions read or modify. The keys themselves are never created, altered, or disabled in AWS KMS by any of them.